Priya builds test rigs for kiosk software, and one test calls for a button on the keyboard to stay down for ten minutes. Before writing her validation code, she checks what the Claude API allows in a single call.

The relevant type is `BetaComputerHoldKeyInput`, the input of the `hold_key` action in the Claude API beta computer toolset. It takes two fields. `text` is a string giving the key or key-combination to hold. `duration` is a number giving how long to hold it, in seconds, with a maximum of 300.

```json
{"text": "Down", "duration": 300}
```

That input sits exactly at the ceiling of five minutes. Priya's ten minutes would be a `duration` of 600, which is over the maximum, so one `hold_key` call cannot express it. Her validator treats the value as seconds and rejects anything above 300.